A biotech startup's operations dashboard charts how connector requests in Claude Enterprise get answered. The developer searches the Activity Feed, the Compliance API's record of events, for a decision value of `denied`, and the rejection chart stays empty.

The activity to read is `admin_connector_request_resolved`, and its vocabulary differs. The feed records it with `decision` set to `approved` when a key approves a request. When a key or an owner denies a request, `decision` is `dismissed`. The key here is an Enterprise Admin API key writing through the Connectors API, which is in beta and unavailable with HIPAA readiness enabled.

The chart should match `dismissed`, bearing in mind that setting a request block records that value too. To show how many people heard back, use `resolved_count`, the number of waiting members that the decision answered. Feed access needs `read:compliance_activities` or `read:org_audit`.